**Q: How does Claude talk to Open Targets? I assumed it was just generic access to a website, with Claude left to figure out the data by itself.**

It is more specific than that. The Open Targets integration depends on Claude's ability to use remote connectors, which is how Claude reaches the Open Targets Platform, a resource for finding and prioritizing drug targets. The connector supplies an interface built for this purpose, together with instruction on how to access the Platform's data and analyses and how to interpret them. Claude therefore gets both a route to the data and guidance on reading it.